`budget`, a field of the session object in Claude Managed Agents on Amazon Bedrock (beta), reports the session's enforced spend ceiling as a `BetaManagedAgentsBudgetLimit`. It is null when no budget is set. The field can also be absent from the object altogether, and a client should read that absence as no budget, the same as null.